An organization that receives discounts or credits won't find them reflected in the per-repository cost estimates for Claude Code Review. The estimates are made at list price before those reductions, and they count a review only if Claude posted it on a pull request. These two rules govern the Repository breakdown table at claude.ai/analytics/code-review; the exact billed figure is on the Anthropic bill.